Managed Agents async tools remove the wait that normally follows a tool call in a Claude Managed Agents session. Once they are enabled, the agent can proceed with other work and respond to user messages while earlier calls are still in progress. Two costs come with the feature. The client has to answer tool calls in a different way than it does without them, and the session's runtime and token cost can rise.